**Code review: an async Claude client in Python**

A pull request adds this script, which calls the Claude API through the Anthropic Python SDK's asynchronous client:

```python
import asyncio
from anthropic import AsyncAnthropic

client = AsyncAnthropic(api_key="my-anthropic-api-key")


async def main() -> None:
    message = await client.messages.create(
        max_tokens=1024,
        messages=[{"role": "user", "content": "Hello, Claude"}],
        model="claude-opus-5-6",
    )
    print(message.content)


asyncio.run(main())
```

**Async structure: approved.** The script imports `AsyncAnthropic`, awaits `client.messages.create` within a coroutine, and launches that coroutine through `asyncio.run(main())`. This is the expected pattern.

**Literal key: change requested.** Merging this would commit the credential. Remove the argument and write `AsyncAnthropic()`, because reading `ANTHROPIC_API_KEY` from the environment is the default. For local work, set that variable in a `.env` file and load it with python-dotenv.

**Workspace: question.** What kind of key will this run with? A personal key or a service account key that is scoped to the organization calls for the workspace ID in the `anthropic-workspace-id` header of the request.

**HTTP backend: suggestion.** As written, the client uses `httpx2`, the SDK's default. The description mentions many concurrent requests, so consider `aiohttp`, which the SDK supports for improved async performance. Run `pip install "anthropic[aiohttp]"`, import `DefaultAioHttpClient` from `anthropic` alongside `AsyncAnthropic`, and open the client inside `main` with `async with AsyncAnthropic(http_client=DefaultAioHttpClient()) as client:`.